High-volume tasks that need both reasonable intelligence and low cost are the use case for which Anthropic calls one model pairing a strong option. By the company's April 9, 2026 evaluation figures, the pairing was 85% cheaper per task than Sonnet 4.6 working alone, at the price of a score 29% behind it. It was more expensive than the small model running unaided, since consulting a larger model for guidance adds cost. The pairing applies Anthropic's advisor strategy with Haiku 4.5 as executor and Opus 4.6 as advisor.